On a whiteboard at a brewery-inventory startup, the planned process ends with "our reviewer marks the request done." The developer who drew it assumes that Anthropic's requests to look into flagged messages work like in-house tickets.

Enterprise Frontier Safeguards (beta) divides the work differently, and all of it passes through the Case bucket, the storage the startup selected for these files:

1. Anthropic writes a Safety Case, a JSON file asking for an investigation of a set of messages, to `review-cases/<id>.json`. It adds a Transcript only for each message that it has a copy of, so some messages may have none.
2. The startup's team investigates and writes a response file under `review-responses/` in the same bucket.
3. Anthropic closes the Safety Case.

The last box on the whiteboard therefore belongs to Anthropic. These paths are for Amazon S3.